**The "CMA" acronym in claude-quickstarts**

"CMA" is an acronym that the CLAUDE.md development guide of the anthropics/claude-quickstarts repository says never to use. Prose and comments must write "Managed Agents" or "Claude Managed Agents". Identifiers, file names and log prefixes must also spell the name out. The guide gives two examples: a file is named `managed-agents.ts`, not `cma.ts`, and a log prefix is `[managed-agent]`, not `[cma]`. The convention applies to all quickstarts.